A product manager at a language-learning app, Priya, already pays for several analytics tools. Before her team starts building dashboards in Claude, she asks which analytics companies Anthropic is working with on that product.

The product is Claude Data, formerly Claude Dashboards, which lets teams ask questions of their company's data and became generally available on November 10, 2026. In announcing it, Anthropic said its partners for Claude Data include Amplitude, Mixpanel, Omni, PostHog, Sigma, and ThoughtSpot.

Priya can compare those six names with her team's subscriptions. They were listed separately from Amazon Redshift, BigQuery, and ClickHouse, which Anthropic gave as examples of tools holding the company data that teams ask questions about. More generally, Anthropic said outputs made in Claude can be brought directly into its partners' tools when ready.